The Verification Portal, Anthropic's site for linking cloud accounts, can include a question about what the account is used for. It comes up for two kinds of account, an AWS account or a Google Cloud project, after you grant verification access and before you click **Verify**. You answer with one of two options, **Internal use** or **Customer use**, and a later change to that answer needs Anthropic support.